A partner who reviews his team's client materials asks how a report meant for last quarter could cover different months without any error appearing. He assumes that a wrong window would have caused a failure somewhere.

The rules that Anthropic's Claude for Financial Advisors plugin sets for report-only portfolio systems, meaning systems that run reports but return no structured holdings, describe this trap. A report's parameters can come back with a date range already filled in, and that default is not the period being worked on. If the default is passed through, the system runs a report for some other window. The call still succeeds, so nothing shows that the period is wrong. For this reason the rules tell Claude never to pass a pre-filled range through, and to set the start and end itself before the report runs.